**Beginner question about Claude Managed Agents: I measure tool latency as the gap between a call event and whatever comes right after it. The numbers look wrong with async tools. Why?**

The next event often may have nothing to do with that call. In Claude Managed Agents (beta), async tools allow the agent to keep working and respond to messages while a tool call is open, so other events can land between a call and its result. One possible order has a `user.message`, an `agent.message` and several status events between an `agent.custom_tool_use` event and its `user.custom_tool_result`.

Position in the stream doesn't link the two. Store each call's ID when its event arrives, and match each result to its call by that ID before you compute the gap.